**What counts as an "artifact" in Claude? I thought it only meant code snippets.**

Code is just one kind. Artifacts are the outputs you create with Claude, and they come in six types:

- designs
- decks
- living documents
- code
- diagrams
- interactive tools

Your plan matters for half of that list: designs, decks, and living documents are available on paid plans. So if you want to build a deck with Claude, for example, you need a paid plan. A diagram or an interactive tool that you make with Claude is as much an artifact as a piece of code. Paid plans also save your artifacts in the Artifacts tab, where you can keep editing and sharing them.